Five items come back from a triage of a proposed AI use case: a classification, the reasoning behind it, a table of conditions (only for a conditional result), a governance tier and cross-plugin handoffs. They are reached by clearing up a vague description, looking the case up in the team's registry, checking it against the team's red lines and then classifying. A case that the registry lacked also prompts a proposed update to it. This is the workflow of use-case-triage, a skill in the ai-governance-legal plugin of Anthropic's claude-for-legal repository.